Structured data, interfaces and errors each have a prescribed form in code contributed to Anthropic's computer use quickstart. For structured data the answer is a dataclass, and `tools/base.py` holds examples to look at. An interface is defined with an abstract base class (ABC). Error handling goes through two classes, `ToolError` and `ToolFailure`. These conventions are part of the coding standards in the Computer Use Demo's `CONTRIBUTING.md`, within `anthropics/claude-quickstarts`.